**Q: Once my Managed Agents session finishes its task and goes idle, the transcript gets cleaned up automatically, right?**

It doesn't. Sessions in Claude Managed Agents, which is in beta, are stateful resources, and a transcript persists until you delete it. A session moving to `idle` doesn't remove it.

You can see that statefulness when you use outcomes, the feature in which an agent iterates toward a defined result scored by a grader against a rubric. When the grader's result is `satisfied`, the session transitions to `idle`. After the final evaluation you can continue it as a conversation or start a new outcome, and the session retains the history of the prior outcome. If you no longer want a transcript kept, deleting it is up to you.